At the point where your back end creates or links the account, Step 5 of the Sign in with Claude beta flow, an app with offline access has one more value to save beside the user's `sub`. If an older value is on file for that user, the new one overwrites it. The value comes from Step 3, the code exchange: after you enable **Offline access** and request the `offline_access` scope, the response from `auth.claude.com` includes it as `refresh_token`.